Cancelling a loop in the Ralph Loop plugin for Claude Code comes down to deleting one file. The plugin runs a repeating loop on a single prompt, and its cancel-ralph command needs a way to tell whether such a loop is active and which iteration it has reached. Both answers come from the same place: the file's presence marks an active loop, and its `iteration:` field holds the current iteration number. That file is `.claude/ralph-loop.local.md`.